A quick way to identify which multimodel design a Claude Platform application uses is to ask what one model passes to another. If the thing passed along is a hard decision, the sender is an executor escalating to an advisor, and the design is the executor-advisor pattern. If it is a large quantity of work going to cheaper models, the sender is an orchestrator delegating to workers, and the design is the orchestrator-worker pattern. Either one combines a frontier model with a lower-cost model to keep most tokens at the cheaper rate.